Seat upgrades at a theater box office need the house manager's nod before the agent applies them. The developer must decide what to send for a yes and what for a no.

In Claude Managed Agents, such a call to the theater's own function (a custom tool) arrives as `agent.custom_tool_use` with `evaluated_permission` set to `"ask"`. The TypeScript loop always sends a confirmation, whichever way the manager decides. The tool runs, and its result goes out in a second `events.send` call, only on approval. The developer writes `approvedByUser` and `callTool`.

```typescript
const approved = await approvedByUser(event.name, event.input);
await client.beta.sessions.events.send(session.id, {
  events: [
    {
      type: "user.tool_confirmation",
      tool_use_id: event.id,
      result: approved ? "allow" : "deny",
    },
  ],
});
if (approved) {
  await client.beta.sessions.events.send(session.id, {
    events: [
      {
        type: "user.custom_tool_result",
        custom_tool_use_id: event.id,
        content: [{ type: "text", text: await callTool(event.name, event.input) }],
      },
    ],
  });
}
```

This basic pattern still runs the tool if an interrupt closes the call during approval.